**Q: A collaborator sent me a dataset and the values in `adata.X` look normalized. I want to use scvi-tools, which wants counts. Am I stuck, or could the originals be hiding somewhere in the object?**

Look in two other places first. When `adata.X` appears normalized, the data preparation reference of the scvi-tools skill (part of Anthropic's Bio-Research plugin) says to check for raw counts in `adata.raw` or in a layer named `counts`:

```python
if hasattr(adata, 'raw') and adata.raw is not None:
    print("Found adata.raw")
    adata = adata.raw.to_adata()

if 'counts' in adata.layers:
    print("Found counts layer")
```

If `adata.raw` exists, `adata.raw.to_adata()` gives you an object built from it. If `adata.layers` has a `counts` layer instead, you specify that layer later in `setup_anndata`, the function that registers data for the model.